# Briefing: server validation of new TRES rollup rules

**Context.** The tres-rollup-rules skill in the TRES Finance plugin for Claude Code creates rollup rules, which aggregate repetitive sub-transactions into daily or monthly entries. Candidates first pass the checks of the companion tres-rollup-review skill, but the TRES Finance server validates them again and is the final authority.

**The call.** `createSubTransactionRollupRules(rules: $rules)` takes a batch typed `[RollupRuleCreationRequest]!` and runs through the TRES Finance MCP connector's `execute` tool. It answers per rule:

```graphql
results {
  rollupRuleId
  validationIssues { blocking type message }
}
```

**What the server enforces.** Claude is told never to propose a rule that breaks these constraints.

- `senderIdentifier` is valid only on INFLOW rules and `recipientIdentifier` only on OUTFLOW rules. On an outflow the sender is always the user's own wallet, and the reverse holds for an inflow.
- `senderIdentifier` cannot be combined with `originalSenderPrefix`, nor `recipientIdentifier` with `originalRecipientPrefix`.
- `startDate` has to come before `endDate`.
- The organization cannot already hold a rule with identical `rule` JSON.

Matching transactions and overlaps with other rules are also re-checked by the mutation and reported as `validationIssues`.

**Reading the result.** Step 6 of the skill assigns each rule a color.

| Response | Color | Meaning |
|---|---|---|
| `rollupRuleId`, no issues | Green | Created |
| `rollupRuleId`, only non-blocking issues | Yellow | Created, issue noted |
| An issue with `blocking: true`, no `rollupRuleId` | Red | Failed, `message` quoted |

Green and yellow rules are not active at once: they start as `PENDING` and activate on the next processing cycle.